A spot in a draft where a legal authority belongs gets a placeholder in the Litigation Counsel Plugin (litigation-legal), which is part of Anthropic's claude-for-legal repository. Before the draft is sent, counsel is expected either to supply the authority or to confirm it. The plugin's README gives the marker for this purpose in the following form:

```
[CITE: specific cite needed]
```